Holding the mic while speaking and releasing it to send a message to Claude is called hold to talk, and it is one way to use dictation wherever the app offers it. Dictation, which writes your speech into the message box as text, also has a standard sequence. Phone users tap the mic, say their message and send it with the arrow. Computer users press the mic, say their message and send it whenever they are ready.